# Worked Example: A March Intercompany Prompt for Claude Cowork

A controller has the US and EMEA subledger exports, a March FX rate sheet, and a journal entry (JE) template in one working folder, with Claude Cowork pointed at it. This is the prompt:

```
Reconcile the March intercompany balances across both subledgers. Normalize FX to USD at the month-end rate, fuzzy-match by amount and reference, and sort the differences into timing, rounding, and true breaks. For every true break, draft the journal entry with Dr/Cr, memo, and support reference, and write the recon workbook to this folder.
```

Four choices explain why it works.

**"At the month-end rate."** The controller supplied the reference data by placing the rate sheet in the folder. Cowork therefore takes the rate from a file the controller trusts rather than from a number it looked up.

**"Fuzzy-match by amount and reference."** The prompt names the matching method. References never line up perfectly across entities, and a fuzzy match, one that tolerates near-misses, catches the pairs that a VLOOKUP drops.

**"Timing, rounding, and true breaks."** These three buckets are the controller's own classification. Stating them a single time is enough for the workbook to come back already sorted that way.

**"Dr/Cr, memo, and support reference."** Each part of the entry is spelled out: the debit and credit, the memo, and the pointer to support. Listing all of them leaves the drafted JE one review away from posting.

The result is a recon workbook and a JE draft, written by Cowork to the same folder, ready for the controller's review.